# How to convert async tool calls into ordinary calls in the Claude Messages API

Some errors in Messages API requests with async tools are fixed by rewriting the conversation so that every tool call has exactly one final result. An async call can have a first result that says it is still running (`status: "running"`) and late results, which are further `tool_result` blocks for the same call. When a fix names a single call, apply the steps to that call only.

1. **Finish every running call.** Either wait until its final result arrives or end the call yourself.
2. **Rewrite the first result.** In `messages`, swap each async call's first result for one final result that holds the output you want Claude to keep. Omit any text saying that the call is running.
3. **Delete the late results.** Take them out of `messages`, and drop each `user` message that becomes empty. If the last entry in `messages` is now a response from Claude, append a `user` message after it.
4. **Remove the wait tool if the fix calls for it.** Delete the entry of the wait tool (named `wait`) from `tools`, along with every `tool_addition` or `tool_removal` block that refers to it. Past wait calls and their results may remain in `messages`.

Expect a cost in caching. The edits invalidate the prompt cache starting at the first message that you changed, and step 4 invalidates it from the very start. Where responses contain thinking blocks, the edits can also fail the prefix check.

On a message thread, make the edits in your own copy of the conversation and replay that copy in a new create request.